**Letting a quiet Claude Code stream wait longer**

When a streaming model response pauses long enough for Claude Code to abort it, a single variable extends both the event-level watchdog, which watches for parsed events, and the byte-level watchdog, which watches for bytes on the wire. That variable is `CLAUDE_STREAM_IDLE_TIMEOUT_MS`. It can't shorten the wait below 5 minutes, because smaller values become 5 minutes, and the byte-level watchdog uses at most 30 minutes of it. Starting with Claude Code v2.1.328, going past 5 minutes stretches the body idle timeout (5 minutes by default) as well, to a maximum of 30 minutes.

```bash
# 15 minutes
export CLAUDE_STREAM_IDLE_TIMEOUT_MS=900000
```